Marisol maintains the tools for a bike repair co-op. She changed her parts-lookup MCP server so that she starts it herself and Claude Code reaches it at an address on her laptop. She then told the mechanics it was ready to share, and none of them could get through.

What she switched to is MCP's Streamable HTTP transport, one of MCP's two main ways for an app and a server to exchange messages. With Streamable HTTP, you start the MCP server yourself, and an app connects to it at a URL. Having a URL doesn't make it shared, though. On her own computer the server is still only for Marisol. On a hosting service, many people can use it. Before hosting it at a public HTTPS URL, she should add sign-in unless every tool is safe for anyone to use.